The ICD-10-CM Coding Skill, part of the Claude for Healthcare plugin, performs claim selection, meaning it decides which conditions in a clinical note belong on the claim for an encounter. It includes the reason for visit and the conditions managed during that visit. Three kinds of content stay off the claim: history mentions, uncertain diagnoses, and symptoms that a coded diagnosis already explains.